**Q: I made a skill through the Go SDK a while ago and now want to publish a newer revision of it. Do I call `client.Skills.New` again?**

No. In the Anthropic Go SDK (anthropic-sdk-go), `client.Skills.New` creates a skill, while versions of an existing skill have their own method, `client.Skills.Versions.New`. Pass it a context, the skill's ID as a string, and an `anthropic.SkillVersionNewParams` value. The SDK sends POST /v1/skills/{skill_id}/versions and returns `(*anthropic.SkillVersion, error)`, so the result describes the new version and not the skill as a whole.

```go
// client is your SDK client, skillID is a string,
// params is an anthropic.SkillVersionNewParams
skillVersion, err := client.Skills.Versions.New(ctx, skillID, params)
if err != nil {
	return err
}
```